**Q: We're on Anthropic's legacy zero data retention arrangement. I assumed that means no safeguards check our Claude requests at all. Is that right?**

That assumption is mistaken. Customers who rely on Anthropic's legacy zero data retention (ZDR) are protected by Claude's classifiers. These are real-time safeguards that screen individual requests to assess whether they might cause harm.

The limit lies in their scope, since they judge one request at a time. Anthropic notes that sophisticated attacks generally occur across multiple queries, and that any single request might look harmless in isolation. To catch such attacks, Anthropic uses a second defensive layer, automated safety monitoring, which it can provide through Enterprise Frontier Safeguards without storing customer data.